A retired teacher wants to sell his old sedan directly to another person, but he has no idea how to write an appealing ad. Cox Automotive's Autotrader Private Seller Exchange (PSX), which powers consumer peer-to-peer vehicle sales, can draft the text. According to Anthropic's case study, PSX uses Claude, accessed through Amazon Bedrock, to automatically generate used vehicle listing descriptions. The system combines the seller's input with verified vehicle data, and it keeps human review and editing in place to ensure quality and accuracy. The stated purpose is to let private parties market their vehicles more effectively while maintaining trust in the marketplace. The case study reports 80% positive feedback from sellers using AI-generated listing descriptions.